A custom driver for Claude's browser toolset (beta, Python and TypeScript SDKs) overrides only the actions that its browser supports, but it always has to report the browser's state. Anthropic's example driver `MyBrowser` shows the combination. It offers three actions, `navigate`, `screenshot` and `left_click`, on top of a `backend`, your own wrapper around Playwright or a similar browser automation library. It then adds the report of open tabs and recent changes that no driver can leave out. That method is named `browserState` in TypeScript and `_browser_state` in Python.